Zero tokens is what an unread reference file costs when it is bundled in an Agent Skill, a directory of instructions and materials for Claude on Claude Platform. A Skill might hold dozens of such files. For a task that needs nothing but the sales schema, Claude opens that single file and leaves the others on the filesystem. Selecting files task by task in this way is known as on-demand file access.